An appliance maker's support tool passes manuals to Claude in five languages. The developer wants one constant that converts a manual's length in characters into its size as the model sees it, so that a single limit can cover every market.

No such constant exists. Claude measures text in tokens, the smallest individual units of a language model, and the number of characters a token represents depends on both the model and the language. The figure of approximately 3.5 characters per token describes English text on earlier models. Claude 4.7 and later models and Claude Mythos Preview use a newer tokenizer that produces approximately 30 percent more tokens for the same text.

For exact numbers, the developer uses token counting on each translated manual with the model the tool will actually use, and counts again if that model changes.